The Epiq AI plugin for Claude provides five tools, which its Claude marketplace listing names in this order:

- `list_collections`
- `list_my_accounts`
- `list_projects`
- `search_documents`
- `search_entities`

The listing describes the plugin as accelerating fact research in legal and compliance matters by surfacing Epiq AI project and matter information directly in Claude.